**Q: I want to know how many processes and threads one session uses on our Claude Code self-hosted runners. Can I just send a test session to one of the production runners?**

You can't target a runner that way, because sessions are routed to an environment, not to a particular runner. Isolate one instead. Start a single runner at `--capacity 1`, with nothing else in its container or systemd unit, on a host that runs no other runner (on Kubernetes, the host is the node). Make it the sole runner in its environment, for instance one you create for this test. Hold off on starting the session until you've located the runner's cgroup directory, since you need it before the build begins. Self-hosted environments are in public beta on Team and Enterprise plans.